Fatima leads a team that ships a scheduling product on long release cycles. An engineer proposes building a core feature on Claude's automated memory reorganization and hard-coding the response fields throughout the codebase. Fatima asks whether they'd get the usual advance warning before anything changes.

They might not. The feature in question is the Claude API's Dreams API, where a dream is an asynchronous job that reads a memory store and past sessions and writes a reorganized version of that store. The Dreams API is in research preview. Its request and response shapes are volatile and may change without the deprecation period that applies to stable endpoints.

That status covers calls such as `POST /v1/dreams/{dream_id}/archive` and the `BetaDream` object they return. Fatima can still approve the work, but it makes sense to keep the parsing of dream responses in one module that is easy to update.